A school librarian who tends to run over time is preparing to present on AI to her staff. Her usual fix is a stack of index cards, one per slide, with key points and a scribbled minute count on each.

If she facilitates with the AI Fluency for pK-12 Train the Trainer kit from Claude Academy, that work is already done. The kit's facilitator guide contains slide-by-slide talking points and timing, and it is built into the workshop deck as speaker notes that she can toggle on. She opens the deck, turns on the speaker notes, and finds what to say and the timing for each slide. The kit assumes she has already built her own fluency through AI Fluency for pK-12 Educators, so she should take that course first if she has not.